**Deadline calendar in `subpoena-triage`**

The `subpoena-triage` skill in Anthropic's litigation-legal plugin (claude-for-legal repository) tells Claude to calendar four deadlines as an immediate action item. The first is the response deadline under the researched rule; if the user needs more time, a meet-and-confer to extend it is standard. The second is the objection deadline under the federal or state rule plus any local variant. The third is the production date, which applies if no objections succeed. The fourth is the motion-to-quash window, where timing is critical if that path is pursued.